**Briefing for IT and admins: session counting in the Claude Enterprise Analytics API**

On Nov 20, 2026, Anthropic posted a Claude changelog entry announcing that the Claude Enterprise Analytics API had changed how it counts sessions for chats in Chat and Cowork unified. The entry applies to Enterprise accounts and is addressed to IT staff and admins.

*How the rollout works.* The new counting rule arrives gradually, chat by chat. Existing chats can switch later than new ones, and a chat stays on the old rule until its own switch happens. During the rollout, an organization can therefore have some chats counted under the old rule and others under the new one.

*Which numbers can move.* Anthropic named these effects:

- Session counts can rise or fall.
- Message counts can rise or fall.
- The chat count in user activity can rise.
- Other counts can change as well.

For the detail on each field that changes, Anthropic directed readers to the release note.

*Skill spend.* The same announcement carried a warning about spend figures. According to Anthropic, the API can leave out some spend for skills that Anthropic didn't make. As a result, some of the skill spend figures that the Claude Enterprise Analytics API reports can be lower.